A freelance developer has built a note-taking app for Zoom and notices that users open it in different places: sometimes beside a live meeting, sometimes in the main window with no call running. She wants the app to know where it is before it draws anything.

The Zoom Apps SDK reference in the partner-built Zoom plugin, part of Anthropic's knowledge-work-plugins repository, explains that a Zoom App can run in multiple surfaces within the Zoom client. The object returned by `config()` carries a `runningContext` property naming the surface where the app is currently loaded, so she reads it as soon as configuration finishes:

```javascript
const configResponse = await zoomSdk.config({
  capabilities: ['getMeetingContext', 'getUserContext'],
  version: '0.16'
});

console.log(configResponse.runningContext);
```

The logged value is a string such as `'inMeeting'`, `'inMainClient'`, `'inWebinar'` or `'inImmersive'`.